**`claude ultrareview > findings.txt` dies with `Error: Workspace not trusted`. No prompt, nothing. Why?**

Redirecting output to a file leaves Claude Code unable to ask you its trust question. In an untrusted folder, `claude ultrareview` (the subcommand that runs ultrareview, Claude Code's research-preview cloud code review) normally asks `Trust <folder>? [y/N]`. Whenever it can't put that question to you, it exits with `Error: Workspace not trusted` instead. Output sent to a file is one such case, and a CI job is another. The exit code is 1.

On Claude Code v2.1.309 or later, appending `--trust-workspace` trusts the folder for that run. Use it only if you trust the folder's code, since trust lets git and Claude Code run programs named in its git configuration and project settings.